**The Messages API across models, with its data handling terms**

The Messages API is Claude Platform's interface for direct model prompting, and it is available on every Claude model. It holds two data handling eligibilities. HIPAA readiness is listed as eligible. Zero data retention is also listed as eligible, covering standard API calls for generating Claude responses, but restrictions apply to Covered Models. The endpoint to which these terms apply is `/v1/messages`.